**Q: I'm listed as Admin on our Claude account, so I assume I can do the nonprofit AI policy setup myself. Right?**

Not on your own. Claude Academy's nonprofit data-handling and AI use policy tutorial is meant for the person in charge of the organization's Claude settings who holds the Owner or Primary Owner role. "Admin" is a separate, narrower role in Claude: Admins invite and remove people, but they can't change the organization settings that the tutorial's third phase configures.

Confirm your role under Organization settings > Members. If it says Admin, pair up with an Owner and work through the tutorial together. The tutorial covers both Team and Enterprise plans.